A compensation analyst's company is opening an office in a new city and adding several job titles, so its salary bands, the pay ranges set for roles, need building out and then checking. She wants to know whether Claude's connection to Ravio reaches that kind of work.

The tool list of the Ravio MCP, in the Claude marketplace, includes six tools for creating, extending and checking salary bands:

```
create_band_group
create_band_location
create_bands_from_market
add_job_titles_to_band_group
add_geographical_location_to_band_location
get_band_issues
```

Three names begin with `create_`, and they cover a band group, a band location and bands from market. Two begin with `add_`: one names job titles and a band group, the other a geographical location and a band location. The last, `get_band_issues`, is the checking tool. Using any of them takes an Admin, HR, Market Analyst, or Recruiter role on a paid Ravio plan.